**I like my standalone terminal app more than the one built into IntelliJ. Can Claude Code still hook into the IDE from there?**

It can, with one extra command. The simplest route is running `claude` in the JetBrains IDE's integrated terminal, which makes all integration features active. From an external terminal, you make the connection yourself.

With the Claude Code JetBrains plugin installed, change to the directory of the project you have in the IDE and start Claude Code:

```bash
claude
```

Next, enter the `/ide` command and pick your IDE:

```text
/ide
```

Claude Code tells you when the link is established, with a message such as `Connected to IntelliJ IDEA.` The starting directory matters here: launch `claude` from the IDE project's directory rather than from somewhere else on disk.